**I've got a long list of accounts and not much time. What does the Common Room watchlist put at the top of its report, and how does it choose?**

The report opens with a short list of three to five changes, the ones most worth acting on. The watchlist skill in the partner-built Common Room plugin (anthropics/knowledge-work-plugins) tells Claude to rank them by four criteria: recency, signal strength, fit and deal stage. The report's "Act on these" table shows what changed, when, why it matters and a next step. Accounts with a smaller change get one line each further down, under "Also changed".